**Glossary of secret storage terms in Claude Managed Agents**

The terms below belong to the vault feature of Claude Managed Agents, which is in beta.

**Vault.** A container for secrets, addressed under `/v1/vaults`. Anthropic manages the credentials in a vault on the developer's behalf. The vault is the object that gets attached to sessions.

**Credential.** One individual secret stored inside a vault. Its path includes the vault that holds it, so both IDs are needed to reach it: `/v1/vaults/{vault_id}/credentials/{credential_id}`.

**`vault_ids`.** The field through which a vault is attached to a session. A developer whose session needs secrets stores them in a vault first and then names that vault in `vault_ids`.

**MCP OAuth credential.** The first of three kinds of secret that a vault accepts. It is an MCP credential based on OAuth, and it has auto-refresh.

**MCP static bearer token.** The second kind, and the other form that an MCP credential can take in a vault. It is a static token. Auto-refresh is a property of the OAuth form.

**`environment_variable` credential.** The third kind. It is substituted into outbound requests at egress.

The terms fit together in a fixed order. A secret of any of the three kinds is stored as a credential, the credential sits in a vault, and the vault reaches a session through `vault_ids`. A team with one OAuth credential and one static bearer token for its MCP connections could therefore keep two credentials in a single vault and attach that one vault to its sessions.